Knowing a field well makes you better at assessing what an AI says about it, and a person lacking that expertise might have trouble telling a strong explanation from a weak one. Claude Academy's AI Fluency Framework Foundations course has you explore this by evaluating Claude's explanations in your own domain and then discussing with Claude, in that same conversation, where a non-expert could struggle. The exercise is called Expert Discernment.